**Questions about models, providers and fast mode in Claude Code**

*Claude Code says a model isn't on my provider deployment. Where is the fix?*
It is in the message. `The model ... is not available on your <provider> deployment` states what to do.

*Why did Claude Code change models without my asking?*
If the model isn't available to your account, Claude Code can use a fallback and show `Switched to <fallback> because <model> is not available`.

*Which data messages belong to which platform?*
On Amazon Bedrock, the data retention message is `data retention mode ... is not available for this model`. On Agent Platform, the data sharing message is `Access to this model requires data sharing to be enabled`. A third one, `In order to access this model, your organization or workspace must have data retention enabled`, is resolved by switching to a model available under ZDR (zero data retention).

*Does region matter for fast mode?*
It does on Agent Platform, where `Fast mode needs Vertex region` is the message tied to using fast mode.

*Does the model matter for fast mode?*
Yes. Two messages relate to Opus 5.6 and fast mode: `<model> runs at standard speed · /fast switches to <model>` and `Staying on <model> for fast mode`. One more fast mode error names a model ID and a parameter without using the words "fast mode":

```
'claude-opus-4-8' does not support the `speed` parameter
```